**Q: Freshly installed self-hosted Claude Managed Agents, and my agent can't search the web. Do I need to open the firewall so the server can reach search engines?**

Opening the firewall won't help, because the server makes no connection of its own for the web search and web fetch tools. Those tools are run by the inference provider, the service that answers the server's model calls, where that provider offers them.

The likely cause is the default setting. Both web search and web fetch are off until you turn on the web tools in the server's settings. Turn them on there, and confirm that your inference provider offers them.